**Archive Session Thread with curl on Google Cloud (Anthropic managed)**

Archive Session Thread is the Managed Agents beta endpoint that archives an execution thread within a session. On Google Cloud (Anthropic managed), the request goes to `claude.googleapis.com`:

```bash
curl https://claude.googleapis.com/v1/projects/$ANTHROPIC_GOOGLE_CLOUD_PROJECT/locations/global/workspaces/$ANTHROPIC_GOOGLE_CLOUD_WORKSPACE_ID/invoke/v1/sessions/$SESSION_ID/threads/$THREAD_ID/archive \
    -X POST \
    -H 'Content-Length: 0' \
    -H 'anthropic-version: 2026-10-21' \
    -H 'anthropic-beta: managed-agents-2026-04-01' \
    -H "Authorization: Bearer $(gcloud auth application-default print-access-token)"
```

The endpoint's usual path, `/v1/sessions/{session_id}/threads/{thread_id}/archive`, follows the `/invoke` segment of the URL.